**How do I know a dump is usable before the upgrade?**

*We upgrade self-hosted Claude Managed Agents next week and this backup is our safety net. What counts as a pass, short of doing a full restore?*

A clean load counts as a pass. Create a second database named `<database>_restored`, load the backup into it, and watch for errors: the backup passes if it loads with none. Then delete that second database. Your deployment keeps running the whole time.

Stop at the load and never start a server on `<database>_restored`. A server there would run the backup's unfinished turns again and call your inference provider and MCP servers, and it could delete stored files if you use the Files API.